Ten identical `<product>` blocks fill the prompt of a comic-shop chain's sales tool. The developer pasted them into the XML template so that Claude would understand that several products belong in the report, then did the same for regions.

A single sample element followed by `...` marks it as repeating. Anthropic's sales-report template for Claude uses this after `<product>`, `<region>` and `<item>`:

```xml
<top_products>
    <product>
        <name>Product Name</name>
        <revenue>$0.00</revenue>
        <units>0</units>
    </product>
    ...
</top_products>
<action_items>
    <item>Action item.</item>
    ...
</action_items>
```

In that example Claude returned three products, three regions and three action items, each built like its sample. Every product had a name, a revenue figure and a unit count. The template itself contains no count, so the comic-shop developer can delete nine blocks and state a number in the prompt if an exact one matters.